**Fallback model validation of your own retry**

A fallback model, the Claude model that takes over a refused request, validates a retry the same way it validates any request. Fields that depend on the model need a check. Set `model` to the fallback model's ID on your platform. Give `output_config.effort` one of the fallback model's effort levels. Async tools require that the fallback model support them. Forced tool use shows how models differ: Claude Haiku 5.5 accepts it, while Claude Sonnet 5.5 rejects it.